**Design note: memory savings in Anthropic C# SDK 13.19.0 and 13.20.0**

This note weighs an upgrade for a .NET Framework service that streams responses, requests structured output and sends large images and PDFs through the Anthropic C# SDK.

*Schema reuse.* Structured output uses a JSON schema inferred from a C# type `T`. In version 13.19.0 (2026-12-09), `CreateJsonFormat<T>` and `CreateBetaJsonFormat<T>` began inferring that schema on the first call only and handing back the identical `Schema` afterwards. Each call allocated less as a result. The returned `Schema` is read-only, so the design must not depend on editing it.

*Leaner fallback bodies.* `BetaRefusalFallbackHandler` is the beta helper that rewrites request bodies for refusal fallback requests. Version 13.19.0 stopped it from escaping `+`, `<`, `>`, `&`, `'`, backticks and most non-ASCII text as `\uXXXX` in those bodies, which lowered memory use for fallback requests carrying large images and PDFs. The meaning of the JSON stayed the same, so tests should compare parsed values and not the raw text of a body.

*Client allocations.* One day later, version 13.20.0 (2026-12-10) reduced allocations in two places: deserializing models, and streaming on .NET Framework. The streaming improvement was specific to .NET Framework, which this service runs on.

*Telemetry destinations.* Version 13.20.0 additionally gave beta telemetry destinations a `delivery_health.traces` field. It is an API addition and not a performance change, but it ships in the same package.

*Decision.* Target 13.20.0 or later, since that covers both helper changes from 13.19.0 and both client changes.